# Questions from a new admin: why do our API keys still send invites?

*I read that API keys can't invite people through the Claude Admin API, yet our old onboarding script does it every week. How?*

Inviting someone (`POST https://api.anthropic.com/v1/organizations/invites`) is a sensitive action, meaning a request that can change who has access, weaken protections, or move data. In a Claude Console organization, the default blocks every type of API key from these requests, and the intended credential is a short-lived access token with the `org:admin` scope. A key that succeeds anyway points to an exception called **Allow API keys to perform sensitive actions** being on.

*None of our admins remembers enabling it.*

Possibly none of them did. Anthropic switched the setting on in some organizations so that existing scripts would keep working.

*Where do I see its current state?*

Open the Security page in the Claude Console, at platform.claude.com/settings/security. An admin turns the exception on and off from that page.

*Should it stay on?*

Only while something depends on it. After the onboarding script and any similar tools have moved to access tokens, turn it off. A script that still sends a key after that gets a 403 with `api_key_sensitive_actions_disabled` in `error.details.error_code`.

*Is a change to the setting recorded anywhere?*

Yes. The Activity Feed in the Compliance API logs it under `claude_organization_settings_updated`, as an update named `api_key_sensitive_actions_enabled`.